**Creating the token secret for a Claude apps gateway**

The Claude apps gateway issues its own bearer tokens, and it needs a secret and a lifetime for them. One command produces a suitable random secret:

```
openssl rand -base64 32
```

Keep the output in an environment variable such as `GATEWAY_JWT_SECRET`, so that `gateway.yaml` holds only a reference and never the literal value. The reference goes in the `jwt_secret` key of the `session` section, and the token lifetime goes in `ttl_hours`:

```yaml
session:
  jwt_secret: ${GATEWAY_JWT_SECRET}
  ttl_hours: 1
```